**`thread.messages` and `thread.previous_message_id`**

`thread.messages` holds the full conversation of an SDK message thread helper, and `thread.previous_message_id` holds the response `id` that the next turn continues from. Message threads are a Claude API beta (`message-threads-2026-08-12`) in which each later request names the previous response instead of resending everything. The forms above are Python's. Other spellings include:

```
C#          thread.Messages       thread.PreviousMessageID
Go          thread.Messages()     thread.PreviousMessageID()
Java        thread.messages()     thread.previousMessageId()
PHP         $thread->messages()   $thread->previousMessageId()
TypeScript  thread.messages       thread.previousMessageId
```